Two teammates compare failures in Claude Code. Elena's audit finished, but one result came back as `null`. Ben's job halted outright with an error. In both cases an agent had stalled until its restarts ran out.

Each was running a dynamic workflow, a JavaScript script that launches subagents through `agent()` calls. An agent restarts at most five times, and the call fails if the sixth attempt also stalls. What follows depends on how the script called it. Inside `parallel()` or `pipeline()`, the run keeps going and `null` takes the place of that agent's result, as Elena saw. When the script awaits the agent directly, the whole run ends with the error, as Ben's did.

For another try, either of them asks Claude to relaunch the workflow.